**Same request body, Opus 4.7 versus Opus 5**

*Hi all! I have an old script written for Claude Opus 4.7 with no `thinking` key anywhere in the JSON. I'd like to point it at Claude Opus 5 and change nothing else. Any surprises waiting for me?*

One to plan for: leaving out `thinking` means something different on the new model. On Claude Opus 4.7 and Claude Opus 4.8, a Messages API request without the field ran with no thinking. On Claude Opus 5, thinking is on by default, so the same request runs adaptive thinking, exactly as if it contained `"thinking": {"type": "adaptive"}`.

If the script should keep running without thinking, send `"thinking": {"type": "disabled"}`. Claude Opus 5 accepts that only at effort `high` or lower and returns a 400 at `xhigh` or `max`.